# How to Get Alerts from Claude Code While Multitasking

For a user with a multitasking workflow, the claude-automation-recommender skill in the claude-code-setup plugin (anthropics/claude-plugins-official) recommends Notification hooks for alerts. A Notification hook is a command that runs when Claude Code sends a notification, and its matcher selects the notification type.

**Step 1: Find the settings file.** The skill's hooks reference places hook configurations in `.claude/settings.json`. If the project has no `.claude/` directory, create one, which is what the skill tells Claude to recommend in that case.

**Step 2: Choose matchers.** Four are listed in the hooks reference: `permission_prompt`, `idle_prompt`, `auth_success` and `elicitation_dialog`. This guide uses the first two. Use `permission_prompt` to be alerted when Claude needs permission for a tool. Use `idle_prompt` to be alerted once Claude has waited 60+ seconds for input.

**Step 3: Attach a command to each matcher.** The skill's example configuration plays a sound for permission requests and displays a notification reading "Claude is waiting" for idle periods:

```json
{
  "hooks": {
    "Notification": [
      {
        "matcher": "permission_prompt",
        "hooks": [
          {
            "type": "command",
            "command": "afplay /System/Library/Sounds/Ping.aiff"
          }
        ]
      },
      {
        "matcher": "idle_prompt",
        "hooks": [
          {
            "type": "command",
            "command": "osascript -e 'display notification \"Claude is waiting\" with title \"Claude Code\"'"
          }
        ]
      }
    ]
  }
}
```

Each entry under `Notification` pairs one `matcher` with a `hooks` list whose item has `"type": "command"`. For permission alerts, the hooks reference suggests playing a sound, sending a desktop notification or logging permission requests. For idle alerts, it suggests playing a sound or sending a notification.